# Comparison: three scripts and the tool requests that each one produces

An application that uses programmatic tool calling sees requests decided by a running script. In this Claude API feature, Claude writes code for the code execution container, and the tools are functions that the code awaits. It needs code execution version `code_execution_20260120` or later. The three Python patterns below each save something different.

**Stopping early saves calls.**

```python
for endpoint in ["us-east", "eu-west", "apac"]:
    status = await check_health({"endpoint": endpoint})
    if status == "healthy":
        print(f"Found healthy endpoint: {endpoint}")
        break
```

If `us-east` is healthy, the application gets one `check_health` request and the other two are never made.

**Branching picks the tool from an earlier result.**

```python
file_info = json.loads(await get_file_info({"path": path}))
if file_info["size"] < 10000:
    content = await read_full_file({"path": path})
else:
    content = await read_file_summary({"path": path})
```

The application receives `get_file_info` first, then exactly one of the two readers. A size below 10000 leads to the full read, and anything else leads to the summary.

**Filtering saves context.**

```python
log_text = await fetch_logs({"server_id": server_id})
errors = [line for line in log_text.splitlines() if "ERROR" in line]
print(f"Found {len(errors)} errors")
for error in errors[-10:]:
    print(error)
```

The application returns the whole log, but the script prints only a count and the final 10 matching lines.

In all three cases a request arrives in the same form: a `tool_use` block with `id`, `name`, `input` and `caller`. A `caller` of `{"type": "code_execution_20260120", "tool_id": "srvtoolu_xyz789"}` marks the call as programmatic, and its `tool_id` points to the code execution call (the `server_tool_use` block) that is running the script.